**Keeping the request list, instructions, and memory attached to a deal**

New documents keep arriving in a data room, and a diligence run in Claude Cowork needs its request list, instructions, and memory to stay with it. Saving a local folder as a project does that. A folder such as `Deals / Project-Silvern` might contain `diligence-request-list.docx` and `diligence-summary-template.docx`; it also receives the index and summary that Claude writes after reading the connected room. You select it in the Claude desktop app with Add folder, which makes it the working folder.